A nightly inventory job written in Rust lists resources through the Claude API and reports a total that looks too low. The code awaits a single `list()` call and counts what comes back.

In the Claude API Rust SDK (the `anthropic` crate, in beta), awaiting a `list()` call gives one page of results only. Anything beyond that page is missing from the job's count.

The SDK can fetch every page on the job's behalf. Where the code now writes `.await` after `list()`, it calls `.auto_pager()` in its place. It then loops on `try_next().await?` to work through the results while the SDK retrieves the pages. A plain `.await` remains the right choice when a single page is all the program needs.